The table and chart rules of the earnings-analysis skill, which is part of the earnings-reviewer agent plugin in Anthropic's financial-services repository, apply to every exhibit in the earnings update report. Each table needs a source line at the bottom, clear column headers and shading on header rows. Each chart needs a "Figure X - [Title]" caption above it, a "Source: [Source]" line below it and professional styling.